Amara runs support automation for an online furniture shop. Once an order has been refunded, her Go agent must lose the ability to refund again, even if Claude has just requested another refund in its latest message.

The Anthropic Go SDK's tool runner offers `RemoveTools` and `RemoveToolsByNames` for this, with the `inline-tools-2026-09-15` beta listed in `Betas` (the runner does not add it):

```go
runner.RemoveToolsByNames("issue_refund")
```

The removal takes effect in the runner immediately. Any call to the removed tool gets the "not found" error result, and that includes a call in the message she was just handed. A call that has already started is not interrupted, however. The tool stays removed until she passes it to `AddTools` again. Server tools, such as web search, are different: removing one only tells the model.